Adding `--format auto` to an `ant` CLI list command overrides the interactive explorer. The explorer is the view that list commands of this Claude API command-line tool open by default when they run in a terminal. In the call below, the flag lets the text of a Claude Managed Agents session's agent messages be printed directly:

```bash
ant beta:sessions:events list \
  --session-id session_01JZCh78XvmxJjiXVy3oSi7K \
  --type agent.message \
  --transform 'content.0.text' \
  --raw-output \
  --format auto
```